**Q: What would a Skill for navigating a company's Google Drive say?**

Anthropic's guide "Skills explained" (March 5, 2026) includes one in its research-agent example, written for a made-up company, Meridian Tech. A Skill is a folder of instructions that Claude loads when relevant. This one documents the top-level folders, such as `/Product/` and `/Research/`, and the file naming format `YYYY-MM-DD_DocumentName_vX`. It then sets four search practices:

```
1. **Start broad, then filter** - Use folder context + keywords
2. **Target document owners** - Sales materials from Sales/, not root
3. **Check recency** - Prioritize documents from last 6 months for current strategy
4. **Look for "source of truth"** - Files with `_FINAL`, `_APPROVED`, or in `/Archives/Official/`
```